Ten thousand Frontier Deployed Engineers by the end of 2027 is the target Anthropic has set for its effort to train engineers in deploying Claude. The effort is backed by $100M in initial investment and begins with one program, the Frontier Deployed Engineer Residency, with further programs to be announced in 2027. These figures belong to Claude Frontier Academy.